**What Varies and What Stays the Same Across Zoom Contact Center Integrations**

The Contact Center Web 5-Minute Preflight Runbook, part of the partner-built Zoom plugin in Anthropic's knowledge-work-plugins repository, attaches conditions to some of its checks and states others without any.

**Checks that depend on the integration**

| Situation | What the runbook calls for |
|---|---|
| Chat, video or ZVA entry point | The `entryId` credential |
| Scheduled callback or campaign/tag use case | The `apiKey` credential |
| In-client app behavior is needed | Verified Zoom App credentials and required scopes |
| Mobile SDK | Verified native service lifecycle and listener registration order |
| iOS integration | Forwarded app lifecycle callbacks |

The choice of path matters too. Lifecycle rules are not the same for the Contact Center app path and the web embed path, and the runbook's first check is to confirm the channel target and integration mode.

**Checks stated without a condition**

On state handling, the runbook says to key state on `engagementId`, which identifies an engagement, because the integration should not assume that one engagement lasts forever. Each active engagement keeps its own isolated service and channel state, and a context-switch event must not discard drafts or chat workflow state.

On cleanup, the channel session should be ended and service resources released cleanly. Ahead of any upgrade, the release notes should be read again for renamed or deprecated methods.

As an illustration, a video entry point and a scheduled callback flow differ in credential, with `entryId` for the first and `apiKey` for the second, while the state and cleanup advice draws no distinction between them.